Saved QuickDesign creatives can be retrieved from a terminal: `quickdesign design list --limit 10` lists up to ten of them, and `quickdesign design download <id> -o ./out.jpg` writes one to a local file. These are the Designs commands of @quickdesign/cli, which talk directly to PostgREST and can also fetch or archive a creative. Before calling them, the quickstart in the CLI's README sets `QUICKDESIGN_SUPABASE_ANON_KEY` to the user's Supabase anon key with `export`.